**Decoding `N` in the missing-header error**

`messages.N.output_config: Extra inputs are not permitted` is the 400 error for a per-message effort change sent to the Claude API without its beta header. The `N` is replaced by a number, the index of the effort `system` message in the `messages` array, which points to the entry that was rejected. Sending the `mid-conversation-output-config-2026-07-01` beta header removes this cause. In the Python SDK, the value goes in `betas`:

```python
betas=["mid-conversation-output-config-2026-07-01"]
```